The office laptop at a climbing gym runs an older macOS and an older Xcode. A staff member who codes on the side wants to use it to add Claude-written training plans to the gym's iPhone and Apple Watch app, by way of Apple's own language model framework.

The Swift package for that job is Claude for Foundation Models, which is in beta, and the toolchain has to be upgraded first. Building with it takes Xcode 27. The app has to run on iOS 27, macOS 27, visionOS 27 or watchOS 27, which for the gym means iOS 27 on phones and watchOS 27 on watches. Xcode 27 and all four OS releases are themselves betas.

The floor is set by Apple's Foundation Models framework: the OS 27 releases are the ones where it supports server-side language models, and the package plugs Claude in as one of those.